**CreateVault, ListVaults and GetVault in the Claude Managed Agents API**

CreateVault, ListVaults and GetVault are the Claude Managed Agents (beta) operations for making and reading vaults, the credential stores that Anthropic manages for a developer. CreateVault makes a new vault, ListVaults lists vaults, and GetVault returns the details of the vault named by `vault_id`.

```
POST /v1/vaults              CreateVault
GET  /v1/vaults              ListVaults
GET  /v1/vaults/{vault_id}   GetVault
```

In the Python and TypeScript SDKs the matching methods are `client.beta.vaults.create`, `client.beta.vaults.list` and `client.beta.vaults.retrieve`.